A message landed in the test inbox, no label appeared, and Oleg, a backend developer, wants to know which steps lie between the arrival of mail and his own code running.

In the Claude Agent SDK email-agent demo (anthropics/claude-agent-sdk-demos), the path runs through a component called the ListenersManager. Listeners are TypeScript files that respond to email events, and the manager dispatches to them in this order:

1. The new email fires an `email_received` event to the ListenersManager.
2. The ListenersManager finds the matching listeners.
3. It calls each one as `handler(email, context)`.
4. The listener returns its result to the ListenersManager.
5. The ListenersManager logs the execution.

Oleg's TypeScript runs between steps 3 and 4, where it can call operations such as `context.addLabel()` or `context.starEmail()`. Executions are logged with timing and results, so the log is where he can check what his listener did.